Nkechi runs the engineering side of a small publishing house, and her research agent mixes several kinds of tools. For the ones she wrote with a schema helper, she put additional definition settings in the same object as the tool's name and description. Now she can't see where such settings go for the agent's MCP tools and its memory tool.

The Anthropic TypeScript SDK uses a different position for those. The helpers `mcpTool`, `mcpTools` and `betaMemoryTool` take the other fields of their tool definition as their last argument, so Nkechi passes them at the end of each call.

The placement she already knew belongs to `betaZodTool`, `betaStandardSchemaTool` and `betaTool`. Those three accept other tool definition fields, named as in the API, right beside `name`, `inputSchema`, `description` and `run`.